Suppose the engineer on release duty for the Claude Agent SDK for Python sees that one platform's package has grown very large, and he wonders whether the whole release will now fail. PyPI rejects any `claude-agent-sdk` file over the project's per-file limit of 250 MiB, which was raised from the default 100 MiB in pypi/support#12263.

One oversized wheel does not block the release. The publish job leaves that wheel out, shows a warning on the run, and publishes the sdist (the source distribution) and the other wheels. The omitted wheel stays in the run's build artifacts, so he can still find it there.

Two cases do fail the release: when the sdist is over the limit, and when every wheel is over it.